tres-cost-basis, a skill in the TRES Finance plugin for Claude Code, notes that many users will come in with a general question like "help me with cost basis". For that case it tells Claude to run Steps 1–3 and then show results. The three steps are to authenticate, to check the cost basis strategy, and to run the calculation.